**`isError` on MCP tool results (Ruby)**

`isError` is the error flag on a Model Context Protocol (MCP) tool result. A Ruby MCP client should check it on each result and forward it to Claude as `is_error`, instead of expecting a failing tool to raise an exception. The Ruby client in the "Build an MCP client" tutorial reads the flag from the value returned by `@mcp_client.call_tool`:

```ruby
result.dig("result", "isError")
```

That value becomes the `is_error` field of the matching `tool_result` block sent to Claude.